**Conversation: is our Priority Tier commitment big enough?**

*Ines leads a platform team with a Claude Console organization. Dev is on call.*

**Ines:** Our production API key is meant to run on Priority Tier, yet the cost report shows token charges. How?

**Dev:** Traffic served under the commitment adds zero token cost on `GET /v1/organizations/analytics/cost`. Anything past our committed capacity is served and priced at the standard tier, so overflow is my first suspect. The beta Usage and Cost Analytics API can show the split. In the Python SDK:

```python
import anthropic

client = anthropic.Anthropic()

rows = client.beta.organization.analytics.usage.list(
    starting_at="2026-09-01T00:00:00Z",
    ending_at="2026-09-08T00:00:00Z",
    workspace_ids=["wrkspc_01JwQvzr7rXLA5AGx3HKfFUJ"],
    api_key_ids=["apikey_01Rj2N8SVvo6BePZj99NhmiT"],
    group_by=["service_tier"],
)

for row in rows:
    print(f"{row.group.service_tier}: {row.usage.total_tokens}")
```

**Ines:** What comes back?

**Dev:** One row per service tier, each totaling the whole week for that workspace and that key. Committed traffic is the row whose `service_tier` is `"priority"`.

**Ines:** Where did those IDs come from?

**Dev:** The Claude Console shows them. The List Workspaces and List API Keys endpoints return them too.

**Ines:** Suppose every request was priority. Is the cost zero then?

**Dev:** The token cost is, in both `amount` and `list_amount`. Web search on those requests is still billed at the standard rate, so that shows up.

**Ines:** Can I read the commitment fee from the same report?

**Dev:** No. It's billed separately and isn't in this data. Also remember that `amount` is after discounts but before credits, and that it's a string in cents. `"41280.000000"` means $412.80.